**Keeping an organization's registered tools intact**

An organization's registered tool should reach the listing in Claude Code without a person's plugin deleting or rewording it. There are two ways to recognise one. An entry may say who registered it in `registeredBy`: a plugin in the organization's `prepend` or `append` tier, or one whose id is turned on in managed `enabledPlugins`, keeps the organization's listing under any tool name. An entry with only a name is judged by the pattern `mcp__<plugin>__<tool>`. The events involved are `tool.list` and `tool.offer`, and the mod that guards them is sec-default.